**Running and viewing a Text to SQL evaluation**

A developer who wants to test Claude's natural-language-to-SQL output needs one step that executes the tests and another that displays what happened. In "Text to SQL with Claude," a Claude Cookbook guide published September 23, 2024, the tests start with:

```bash
promptfoo eval
```

The results are then rendered with:

```bash
promptfoo view
```

Both commands belong to Promptfoo, the open source toolkit for evaluating large language models on which the guide's framework is built. Its settings are kept in `evaluation/promptfooconfig.yaml`.